A Windows app built on the Zoom Video SDK that crashes as it exits is cleaning up in the wrong order, according to the common-issues guide in the partner-built Zoom plugin from anthropics/knowledge-work-plugins. The guide prescribes this sequence:

1. If `sdk->isInSession()` returns true, call `sdk->leaveSession(false)`.
2. Keep processing messages until the `onSessionLeave` callback arrives.
3. Clean up the SDK with `sdk->cleanup()`.
4. Destroy the SDK object by calling `DestroyZoomVideoSDKObj()`.